# Decision guide: where a policy change belongs in the OpenShell quickstart

The OpenShell demo in anthropics/claude-quickstarts governs each Claude Managed Agents session's sandbox with a policy. The right place for a change depends on how far it should reach.

**One sandbox needs another host.** Use `openshell policy update` on that sandbox. Mind the access level in the endpoint: `--add-endpoint example.com:443:read-only:rest:enforce` admits `GET`, `HEAD` and `OPTIONS`, and a `POST` to that host is still refused with a 403.

**Every new session needs the rule.** Put it in `policy.yaml`, the one file the demo uses for all sessions.

**Sessions need different policies.** Set `ON_WORK_HOOK` to your own program before `./start.sh`. The per-work-item script `on-work.sh` calls it for `admit`, `policy <file>`, `verify <file>` and `start`. The program sees the poller's IDs in its environment, but the environment key has been dropped by then.

**Policies should change over time within a fixed limit.** Read the neighbouring `openshell-policy/` directory. It is a hook that grows, promotes and shrinks the policy of each kind of agent inside a signed ceiling, and the prover decides every change.

**You need to know whether a policy stayed inside its limit.** Run the prover, a tool installed with OpenShell that tests whether one policy allows anything a boundary policy does not:

```sh
openshell-prover check sandbox.yaml --boundary boundary.yaml
```

In the demo, `boundary.yaml` is `policy.yaml` with `SESSION_ID` and `ENVIRONMENT_ID` filled in, and `sandbox.yaml` comes from `openshell sandbox get "$sandbox" --policy-only`. Exit 0 goes with `result: within_boundary`. Exit 1 goes with `result: exceeds_boundary` and a counterexample request. Exit 3 means undecided, and the README counts every non-zero code as drift.

**You need to know what the agent did.** The prover cannot answer that, because it only compares policies.